**More than a string: rich output from a Claude client tool**

To hand Claude a picture with a short label, a client tool's result on the Claude API uses a list of blocks in place of a string:

```json
"content": [
  { "type": "text", "text": "15 degrees" },
  {
    "type": "image",
    "source": { "type": "base64", "media_type": "image/jpeg", "data": "/9j/4AAQSkZJRg..." }
  }
]
```

This is the `content` field of a `tool_result`, and it also takes `document` blocks (such as `text/plain`) and `search_result` blocks. Member tools of computer use and browser use get a shorter menu: only `text` and `image`, with a single `browser_state` block permitted for browser use.